A lint rule at a logistics-software company flags any Claude model string that is not a short alias. It trips on `claude-mythos-preview` in a log-analysis service, and the developer goes looking for the shorter name, plus a shutdown date for the tracking ticket.

Neither exists. `claude-mythos-preview` is the full ID of Claude Mythos Preview, and the model has no alias. Inventing one would cause API errors, as incorrect IDs do. The model is deprecated, with its retirement date listed as TBA on the Claude API, Claude Platform on AWS, Claude Models on Google Cloud (Anthropic managed) and Microsoft Foundry.

The ticket can record "deprecated, date TBA", and the lint rule gets an exception until the service moves. Its successor is `claude-mythos-5-2`, available to verified organizations only; other organizations use `claude-fable-5-2`.